With threshold compaction, the beta summarization feature of the Claude Messages API (header `compact-2026-01-12`), every content block ahead of a `compaction` block is ignored by the API. Two approaches to history follow from that. One leaves the original messages in the list and relies on the API to remove the compacted content. The other deletes them and sends only the `compaction` block and what comes after it. Async tools narrow the choice: a tool call can still be running at the block, so only the first approach is always safe.